Two colleagues at a bike-share company disagree about a new login option. Ren wants the smallest possible patch, while Olga wants a tidy structure that will be easy to maintain. They would like to see both ideas worked out, and perhaps a middle path.

Phase 4, Architecture Design, of the `/feature-dev` workflow has the goal of designing multiple implementation approaches. The Feature Development Plugin, in Anthropic's `claude-plugins-official` repository, launches 2-3 `code-architect` agents, its specialized design agents, with different focuses:

- **Minimal changes**: smallest change, maximum reuse
- **Clean architecture**: maintainability, elegant abstractions
- **Pragmatic balance**: speed plus quality

Ren's preference matches the first focus and Olga's the second. In the README's OAuth example, the minimal design extends the existing AuthService, the clean one adds a new OAuthService, and the pragmatic one introduces an OAuthProvider abstraction.